**The `deleteUser` call inside `provisionUserWithMeetingSafe`**

`deleteUser` performs the rollback in `provisionUserWithMeetingSafe`, an example function in the Zoom plugin's "User and Meeting Creation Chain" guide (anthropics/knowledge-work-plugins repository). The function provisions a Zoom user and a meeting, and the rollback deletes the user if the meeting step fails. That delete call sits in its own try/catch. If it throws, the code only logs "Rollback failed:" with the delete error's message, and the original provisioning error is then thrown to the caller.

```javascript
try {
  await deleteUser(createdUser.id, accessToken);
} catch (deleteError) {
  console.error('Rollback failed:', deleteError.message);
}
```